Passing after being cut off was uncommon for every model Anthropic tested on its set of roughly 130 repository tasks, using a plain API agent loop with a single attempt per task. Claude Opus 5.5 had 1 pass among 66 interrupted attempts. Claude Fable 5.1 had 9 among 117, and Claude Fable 5.2 had 20 among 226. In the Opus 5.5 and Fable 5.2 runs, one turn hitting the token limit was enough to finish the attempt. The limit responsible was a 16,384-token output cap.